Two messages are enough to resume a first pause of a web search turn in the Claude API's Python SDK: the user's original request and Claude's partial reply. Nothing follows the reply, so there is no extra user prompt and no `tool_result` block.

```python
messages = [
    original_user_message,
    {"role": "assistant", "content": response.content},
]
```

That list goes into a second `client.messages.create(...)` call with the first call's model, `max_tokens` and `tools`. This is the pattern for a response whose `stop_reason` is `pause_turn`.